An agent built on Claude Opus 5.6 may go from one tool result straight to its next call without reasoning in between. That pattern is common when the following call is obvious, because adaptive thinking lets the model decide which results deserve thought. If the agent hurries past results that it should have examined, a developer has two remedies: set a higher effort, or put an instruction to reflect in the system prompt. Both ask for more of the reasoning between tool calls that Claude Platform calls interleaved thinking.